Three files make up the sample code in `managed_agents/example_data/orchestrate`, a directory in the anthropics/claude-cookbooks repository:

```
src/url_utils.py
src/blog.py
tests/test_urls.py
```

Together they contain a buggy `slugify()` function and the failing tests that catch the bug. They belong to a mock maintainer workflow used by `CMA_orchestrate_issue_to_pr.py`, the Claude Managed Agents cookbook in which an agent drives an issue to a merged pull request.